A consultant sells a podcast-production agent that reaches a transcript-hosting service, and her clients want it on whichever platform they already use. Can one setup guide serve all of them?

Mostly. The agent depends on the MCP connector in Claude Managed Agents, which attaches Model Context Protocol (MCP) servers under the beta header `managed-agents-2026-04-01`. It is in beta on four platforms: the Claude API, Amazon Bedrock, Claude Platform on AWS, and Claude Models on Google Cloud (Anthropic managed).

Amazon Bedrock needs its own chapter for two reasons. AgentCore Gateways replace server URLs there, so a step that says to enter the server's `url` does not carry over. The default permission policy also differs from the usual `always_ask`, under which a user approves each tool call. Her guide should list Amazon Bedrock and Claude Platform on AWS as separate platforms.